The credit burndown and the days remaining, two figures on an organization's Analytics page in Claude for Government, changed how they count spend in release 2026.12.16.1. From that release, both counted the spend of all active organizations on the organization's billing account.